**Making the MCP Inspector trust a private certificate**

Connecting the MCP Inspector to an MCP server with a self-signed or privately issued certificate is handled by Node settings. The better option adds trust: save the CA certificates, or the self-signed certificate, in a PEM file and point `NODE_EXTRA_CA_CERTS` at it. Node keeps its bundled certificates and reads the file a single time at startup. The blunter option removes verification: setting `NODE_TLS_REJECT_UNAUTHORIZED` to `0` stops checking certificates on all of the process's TLS connections, including those to OAuth servers. Restrict that one to local development.